**Connecting Office add-ins through an existing cloud platform**

Rafael is the enterprise administrator at a logistics company whose engineering teams already reach their AI models through Amazon Bedrock. Staff now want Claude inside Excel and Word, and Rafael would prefer to use the platform his team already knows how to run.

Claude for M365, the set of Claude-powered add-ins for Excel, PowerPoint, Word, and Outlook, can be used with third-party platforms. Enterprise admins have four connection routes: Amazon Bedrock, Google Cloud Vertex AI, Microsoft Foundry, or an LLM gateway. Rafael's natural choice is to connect the add-ins through Amazon Bedrock. An administrator at a company built around Google Cloud Vertex AI or Microsoft Foundry could pick that platform, and one whose organization runs an LLM gateway could connect through it. If Outlook is part of the rollout, an admin must first complete a one-time Microsoft Graph consent.